**EFS storage options and billing**

Enterprise Frontier Safeguards (EFS) from Anthropic has customers bring their own storage for inputs and outputs. Depending on where they use Claude, that storage can be Amazon S3 or Google Cloud Storage in their own account. The cloud provider bills the customer for it as usual, including reads, writes and key operations, plus any applicable network transfer.